For more than 40 years, stylists at J.Crew have assembled complete looks by pairing pieces in unexpected ways and by balancing proportion, color and layering. On November 12, 2026, J.Crew brought that expertise online. The principles a J.Crew stylist would follow in a store are the ones applied by the company's AI stylist built with Claude, Style Advisor.